# Questions and answers: access in Claude for Life Sciences

Claude for Life Sciences is a set of specialized Claude capabilities for life sciences researchers and organizations. These answers cover who can use it and what access conditions apply to some of its connectors, which link Claude to outside platforms and databases.

**Which account does one researcher need?**
Claude Pro, Claude Max and Claude Ultra accounts each give an individual access to the features and tools.

**What about a whole lab or company?**
Teams get access through Claude for Work. For enterprise questions, contact Anthropic's Sales team.

**Does connecting Benchling change who can see what?**
No. Existing access permissions are maintained. Scientists ask questions of their Benchling R&D platform data and receive summaries that link back to the source experiments, notebooks and structured records.

**What does the Synapse.org connector offer, and to whom?**
Researchers can discover biomedical data across all of Synapse and view the structure of projects. Authorized users can also retrieve information on their data assets.

**What kind of access does Scholar Gateway by Wiley give?**
Its access is authenticated, and it delivers the most relevant snippets of scientific research papers for use within Claude.

**Can Claude also reach the lab's email, files and chat?**
Claude has connectors to workplace and productivity platforms such as Gmail, Microsoft 365, Google Drive, Box, Slack and Databricks, along with many more.

**How does a lab connect some other system?**
It can add a custom connector, which links Claude directly to a tool or data source that matters to the lab's workflow.